An adapter that knows a score but has no confidence interval for it can still report that score in a hillclimb state (schema v2) for the Claude API skill's eval report. The smallest form is a single number:

```json
{"score": 0.81}
```

Richer runs may add the numeric fields `ci_lo`, `ci_hi` and `n`, plus the boolean `significant`, all four of which carry the optional `?` marker. The object with this shape is named `SplitScore`, and `score` is its sole unmarked field.